A cached prompt prefix on the Claude API can become invalid even though the list of Agent Skills in your request stayed the same. This can happen when a custom Skill is referenced as `"latest"` and someone publishes a version with an edited description, because Skill descriptions reach Claude through the system prompt. Pinning the Skill to a specific `skver_...` version ID helps protect the cache against this.